**How many emails per sequence, and over how long, in outreach-composer?**

It depends on the scenario. The outreach-composer skill in Anthropic's Small Business plugin sets four defaults:

| Scenario | Messages | Span |
|---|---|---|
| Cold outreach | 4 | 3 weeks |
| Warm or referral | 3 | 2 weeks |
| Post-meeting follow-up | 2 | 10 days |
| Re-engagement of a quiet customer | 3 | 4 weeks |

Cold outreach gets the most messages, while re-engaging a quiet customer is spread over the longest period. For the structure of each scenario, the skill tells Claude to read `reference/sequence_patterns.md`.